After lowering the default effort in his `settings.json`, a game developer named Tomás wonders whether the Claude Code conversations he sends to the background will notice the edit or keep the old value.

The answer depends on where a background session got its effort. If it came from settings, and not from the `--effort` flag or the `/effort` command, Claude Code reads the settings again each time it starts a process for that session. The saved effort is either the `effortLevel` key or a `modelSettings` entry. Tomás's edit therefore reaches the sessions he backgrounds with `←` or `/bg`, as well as their later restarts by the supervisor, the process that hosts background sessions. A session whose effort he set with `--effort` or `/effort` keeps that chosen value across restarts. Background sessions appear in agent view, which is in research preview.